# Worked Example: Footnoting and Checking a Market Sizing Slide

Suppose Claude is filling a Market Sizing/TAM slide with the pitch-deck skill, which ships in the Pitch Agent plugin of Anthropic's anthropics/financial-services repository and populates investment banking PowerPoint templates from source data.

**Finding the requirements.** Market Sizing/TAM is one of five common slide types covered by the skill's reference file `reference/slide-templates.md`. The others are Market Definition, Competitive Landscape, Financial Summary and Transaction Comparables. For each type the file supplies detailed data requirements, formatting principles and example column headers.

**Writing the footnote.** Assume the slide draws on three research firms and that two figures carry superscript markers, ¹ and ². The skill's format is a `Sources: [Source 1] (Year), [Source 2] (Year).` line followed by a `Notes: (1) [First note]; (2) [Second note].` line. Its own filled-in example fits this case:

```
Sources: Grand View Research (2024), Mordor Intelligence (2024), Markets and Markets (2023).
Notes: (1) Excludes hardware revenue; (2) Includes both B2B and B2C segments.
```

All three firms appear because every source citation belongs in the footnotes. Both markers have notes. Adding a ³ to the body would require a third Notes entry, since the skill permits no unmatched superscript.

**Checking the numbers.** The Data Accuracy part of the skill's pre-delivery checklist comes next. Claude compares each figure with its original document and verifies calculated values, such as a CAGR, against the formulas in `calculation-standards.md`. It confirms years and time periods and the spelling of company and competitor names. If a market figure recurs on another slide, the two values must be identical.